A marketing agency producer wants every webinar in the Zoom sub accounts he oversees to share one look, run audience polls and stream live. He asks his developer how many permissions that means.

The classic OAuth scopes reference in the Zoom plugin (anthropics/knowledge-work-plugins) places all of it under one scope, or named permission: `webinar:master`, "View and manage sub account's user webinars". Polls can be created, fetched, listed, updated and deleted. Surveys have get, update and delete APIs. Streaming has Get live stream details, Update a live stream and Update live stream status. Branding includes Get webinar's session branding, creating, updating and deleting name tags, uploading and deleting wallpaper, uploading and deleting virtual backgrounds, and Set webinar's default branding virtual background.